A customer-facing status sheet for a beekeeping journal app has a line labeled with the dated edition of Claude's interface that the app talks to. The developer filled it in with the release number of the `anthropic` crate, and a reviewer marked it wrong.

The reviewer is right, because two separate versions are involved. The Anthropic Rust SDK has a release number of its own, which follows SemVer as Cargo defines it. The Claude API has an API version, and every request to the API uses one. The currently documented version of the Rust SDK sends `2026-10-21`, which is the value that belongs on the sheet.

That date is stated for this SDK version specifically. Since the SDK is in beta and minor releases before 1.0 can include breaking changes, the developer checks the value again whenever the crate is upgraded.